Diagnosing a failed Claude web search starts with the symptom. An oversized search request, usually caused by a long domain filter list, reports `request_too_large`, while an overlong query reports `query_too_long`. A bad query parameter yields `invalid_tool_input`. Going over the rate limit gives `too_many_requests`, and going over the allowed number of searches gives `max_uses_exceeded`. An internal error shows up as `unavailable`. The Messages API places whichever value applies in the failed `web_search_tool_result` block, in the error object's `error_code` field.

```json
{"type": "web_search_tool_result_error", "error_code": "request_too_large"}
```